Re-running a morning report should not leave two entries for the same day, and rewriting an NCR should not leave two rows for the same nonconformance. Writing each record with `set` by key guarantees that, because a repeat write overwrites the existing record instead of appending. The records, one per production day or per NCR, live in the database that belongs to the dashboard artifact. This keyed-write approach is how the Claude for Manufacturing plugin keeps its pulse idempotent on its live dashboards.